# Code review: a notes pane in a Claude Code mod

A JavaScript mod for Claude Code opens a pane (a sidebar or a framed region above the prompt) that shows a summary, a snippet and a title field. This was the draft:

```javascript
await $.ui.open({ id: 'notes' })

// in the ui.render hook
Box({
  flexDirection: 'column',
  children: [
    Box({ children: [Markdown({ children: ['## Summary'] })] }),
    Code({ source: "console.log('hi')" }),
    Input({ key: 'title', label: 'Title', onSubmit: noop }),
  ],
})
```

**Markdown content.** `Markdown` takes its content in `text`. Move the string out of `children`.

**Language.** `Code` has neither a `language` nor a `path`. Name the language, or supply a `path` that Claude Code can infer it from. The snippet comes from line 12 of its file, so `startLine: 12` starts the numbering there. The VS Code extension shows this element as plain text with no colors or numbers.

**Keyboard focus.** The pane never requests focus. Open it with `focus: true`. Typed letters reach the `Input` only when the field itself has the focus.

**Border.** The author wanted the summary framed. Add `borderStyle: 'round'` and `paddingX: 1` to the inner `Box`. Inside this column `Box`, the rounded border will span the full width of the pane.

The revised version:

```javascript
await $.ui.open({ id: 'notes', focus: true })

// in the ui.render hook; noop is () => {}
Box({
  flexDirection: 'column',
  children: [
    Box({ borderStyle: 'round', paddingX: 1, children: [Markdown({ text: '## Summary' })] }),
    Code({ language: 'javascript', startLine: 12, source: "console.log('hi')" }),
    Input({ key: 'title', label: 'Title', onSubmit: noop }),
  ],
})
```